The Virtual Claude Code Workshop is an online workshop about Claude Code that Anthropic presents together with Tenex. It is a recurring event: instead of one fixed date, it runs as multiple sessions spread over multiple dates. People who want to attend pick the date and time that suits them on the workshop's form.